An engineering director at a logistics company has to brief her leadership on whether large software firms let engineers use AI help on real production code or only on side experiments. She wants one named company with a figure attached.

Datadog offers such a case. The description of a Code with Claude session in San Francisco, titled around how Datadog built a universal machine tool for Claude Code, says that 90% of Datadog engineers adopted AI coding tools for production work in the four months before the talk. Claude Code drove two-thirds of that usage.

In her briefing she should keep the two numbers apart. The 90% counts engineers who adopted AI coding tools of any kind for production work, while the two-thirds is Claude Code's share of that usage. She should attribute both figures to the session description and keep the four-month window attached to them.